An eligible Claude subscriber whose plan stretches twice as far between December 21, 2026 at 11am PT and January 3, 2027 at 4pm PT is seeing an automatic offer at work. The doubling reaches Pro, Max, Ultra, Team and seat-based Enterprise plans with no action from the user, and normal counting returns at 4pm PT on January 3, 2027. Anthropic calls this temporary doubling the Holiday 2026 usage promotion.